**The division of work in "The AI investment firm"**

Anthropic's guide "The AI investment firm" includes a chapter titled "The new operating model," which compares the same working day before and after Claude takes on routine work. Its premise is that the day of any team in a financial firm contains both routine work and decisions that need human input. Before AI, Anthropic says, people had to do both. Now Claude can take on the routine portion, and people can concentrate on decision-making and on work that requires judgment.

The chapter applies this premise to ten seats, its word for the functions at the firm, and groups them into three offices. Four seats belong to the front office: research and diligence, quantitative research, portfolio management and deals, and trading and execution. Three belong to the middle office: risk management, compliance and legal, and operations. The remaining three make up the back office: fund finance and treasury, investor relations, and engineering, data, and security. Each seat gets two lists, one headed "Claude takes on" and the other headed "Stays with the team."

Two seats from opposite ends of the firm show how the lists work. In research and diligence, a front-office seat, Claude reads filings, handles model updates and writes first drafts of notes. The team keeps the thesis, conviction and management access. In fund finance and treasury, a back-office seat, Claude takes on close prep, shadow NAV (net asset value) tie-outs and fee checks. Valuation calls and the administrator remain with the team.